**I barely have a free afternoon most weeks. How much time would "AI Fluency for small businesses" take, and do I get anything to show for finishing it?**

Plan on about 3.5 hours. That is the listed length of "AI Fluency for small businesses" on Claude Academy, and the course includes 1 quiz. You can earn a completion badge at the end: the final part, called "Putting it all together", has you build an AI-augmented workflow and an AI use policy, plan your next steps, and then earn the badge.